Who made the certificate authority (CA)? The answer picks the path when a Claude Enterprise MCP tunnel install with a wrong ID needs the correct tunnel to trust it: one set of steps serves an operator-supplied CA or server certificate, another serves a CA that setup created. Before that, the install stores a connect token from the correct tunnel, unless its token already appears on that tunnel's page. Together these tasks form **Get credentials for the correct tunnel**, which research preview tunnels can use from release 3.0.0.